On Monday morning, Lucía returns to the game prototype she edits over SSH through the Claude Desktop app. The Code tab greets her with a card that reads `Sign in again to continue`, and she considers reinstalling the app.

Signing in is the step that the card calls for. Claude Desktop shows it when a local, WSL, or SSH session in the Code tab needs a new saved sign-in and the user hasn't signed in recently. Lucía clicks **Sign in again** on the card, then signs in.

The request can also come as a banner. If a banner at the top of the Code tab starts with `Sign in again to use Claude Code`, she clicks **Sign in again** on the banner.

A message that starts with `Authentication required` is a separate case, the Not logged in error.